The output format question in the `smb-onboard` checklist of Anthropic's Small Business plugin runs Step 4 of the `brand-style` skill. That step is a six-way multiple choice: visual artifacts (the default), Word docs, markdown, Notion pages, Canva Docs, or best for the skill. The owner's answer is stored verbatim as one of `visual artifacts`, `docx`, `md`, `notion`, `canva` or `best for skill`.